Anthropic's financial services guide to building autonomous AI agents names three sources of mounting pressure on financial institutions. Aging infrastructure requires costly modernization, digital-native competitors are capturing market share, and customers expect real-time, personalized financial experiences. The guide also argues that manual technologies and processes, which were once hallmarks of prudent risk management, now create operational bottlenecks that limit growth and innovation.